`/v1/skills` is the collection path of the Claude Platform Skills API, and it accepts two HTTP methods.

| Method | Operation | Effect |
|---|---|---|
| `POST` | Create Skill | Creates a skill |
| `GET` | List Skills | Lists skills |

The path carries no skill ID. Operations on one particular skill live at `/v1/skills/{id}`, and operations on a skill's versions live further down, under `/v1/skills/{id}/versions`.